An admin console for a manufacturing company's Claude Enterprise account is getting a session browser, and the design includes "delete" and "restore" buttons next to each conversation. The developer searches the session endpoints for calls to back them.

There are none. The Compliance API's session endpoints are read-only in both families: local sessions (those on users' machines) and remote sessions (such as Cowork in the cloud) can be listed and read through them but never deleted.

Restoring is also unavailable for remote sessions. After a remote session is deleted, the remote session endpoints no longer return it, and its transcript is not recoverable through the Compliance API. The messages endpoint answers 404 Not Found for it. The console should drop both buttons, and any transcript that has to outlast a deletion needs to be exported beforehand.